An engineer at an insurance software firm maintains an agent with an orchestrator and several specialist subagents. She has a copy of Anthropic's single agent loop kit and starts dragging her company's agent code into that folder, assuming the analysis has to happen there.

The move goes the other way. The kit's Claude Code skill, found in `skill/`, belongs in her own agent repository, not in the kit's repository. The kit's CLAUDE.md says this directly: "The skill belongs in their agent repo, not here." When a person wants to apply the kit to their own system, Claude is told to point them to the part of the kit's `README.md` headed "Use it on your own system". She should leave her code where it lives, read that heading, and bring the skill to her project.